The evaluation cell in the Claude Cookbook knowledge graph guide scores each gold document twice: once on raw extractor output, and once after mapping names through `alias_to_canonical`, the dictionary produced by entity resolution. It then prints the gold names still absent. In the Python below, `gold` holds hand labels per document, `raw_entities` holds extracted entities, and `ALIASES` maps name variants to gold names. The cell scores entities only, not relations.

```python
def norm(name: str) -> str:
    lower = name.lower().strip()
    return ALIASES.get(lower, lower)

for doc_title, labels in gold.items():
    gold_names = {norm(e["name"]) for e in labels["entities"]}
    raw = {norm(e["name"]) for e in raw_entities if e["source_doc"] == doc_title}
    resolved = {
        norm(alias_to_canonical.get(e["name"], e["name"]))
        for e in raw_entities
        if e["source_doc"] == doc_title
    }
    missed = gold_names - resolved
```